**Q: Fable 5 used to be included in my Pro subscription. I could spend about half my week on it for free. What happened, and is Fable 5.2 free that way now?**

That was a promotion, and it ended on July 19, 2026 at 11:59:59 PM PT. It let subscribers use up to 50% of their weekly subscription limit on Claude Fable 5 at no extra cost. It covered Fable 5 only, so Claude Fable 5.2 and Fable 5.1 were never part of it.

On the Pro plan or a standard Team seat, you can now keep using Fable 5 in two ways: pay with usage credits, which cover usage beyond what your plan includes, or upgrade to the Max or Ultra plan. Separate limited-time launch offers exist for Fable 5.2.